Automatic marketplaces in `allowedPluginMarketplaces` reached further from Claude Desktop v18.57950.1 (2026-12-08), a change for third-party (3P) deployments. They began to also install plugins that they list from other repositories on github.com, gitlab.com, bitbucket.org or the marketplace's own host. For pinned and `url` marketplaces, this covered only plugins that have a full commit SHA in `sha`.